# Help desk answers for users blocked from Claude on mobile

These answers cover Claude Team and Enterprise organizations that use Mobile app restriction, a setting that limits work accounts in Claude Mobile apps and mobile browsers.

**"My app says Not available in this app. Was I logged out?"** No. You stay signed in, and you can log out or switch to your personal account or another organization. A mobile browser shows "Not available in a mobile browser" instead, and Claude Duet's wording may differ.

**"Why wasn't I warned?"** Users aren't notified in advance, so admins should announce a restriction before turning it on.

**"My organization vanished from my phone. Is my data gone?"** Nothing is deleted from your account. Newer app versions may hide the organization and later remove its saved copy from the phone, unsent drafts included.

**"I only get a generic error."** Older app versions are also blocked but may show that error, and they don't remove saved data. An offline phone keeps its copy as well.

**"Is there any mobile app I can use?"** Under the Block unmanaged apps option, Claude for Intune works, and you can sign in to it through your browser. It is available for iOS on Enterprise plans and must already be set up, or you have no mobile app. Links to Claude that open in a browser from it are blocked.

**"Some things still work."** Blocked apps may show notifications from before the restriction, from your other accounts or organizations, and Anthropic product updates (except in Claude Duet). Mobile browser notifications may preview responses. Dictation and read aloud occasionally work, and under Block unmanaged apps artifacts may open in Claude for iOS.

**"My Android computer is blocked."** It is treated as a mobile device.